# Email to a finance analyst sorting Claude charges

**Subject: why Claude shows up on our books in several ways**

You asked how to label the Claude line items. Claude is sold as several distinct products, and the biller plus the management console usually tells you which one you are looking at.

*Claude Platform on AWS* is the Claude API platform, charged through AWS Marketplace. It is a commercial integration: the models run on infrastructure that Anthropic manages, and AWS supplies the billing, the authentication (SigV4 request signing or an API key) and IAM-based access control. Engineers use it to reach the full Anthropic platform from an AWS account, including the Messages API, Agent Skills, code execution and beta features, with some feature limitations. They manage it in the AWS Console and in the Claude Console at `platform.claude.com`, which they enter through the AWS Console.

*Claude in Amazon Bedrock* is a native AWS service. Its charges are AWS service usage, and its home is the Amazon Bedrock console.

*Claude Enterprise procured through AWS Marketplace* is the easy one to mislabel, because it shares a purchasing channel with Claude Platform on AWS. It is a plan for claude.ai, the Claude chat product, and it is not an API platform. Administrators manage it at claude.ai, and its account and migration behavior are not the same as those of Claude Platform on AWS.

*Direct Anthropic accounts* are billed by Anthropic itself. They cover the first-party Claude API and claude.ai plans, and they are managed in the Claude Console and at claude.ai.

For any AWS Marketplace charge, ask the owner whether it pays for API calls or for a chat plan.